**Q: I assumed that once Anthropic lists my MCP server, Anthropic carries the legal risk if a user has a bad experience with it. True?**

The Anthropic Software Directory Terms put it the other way around. By submitting an MCP server, Skill folder, plugin, app, or other software for inclusion in an Anthropic directory, you agree to indemnify Anthropic and hold it harmless from any claims, damages, or liabilities arising from or related to your software. That commitment also extends to users' interactions with the software. So if a user brings a claim connected to how they used your listed MCP server, it is the kind of claim that you have agreed to indemnify Anthropic against.